Kenji's Linux workstation has plenty of free memory, yet the Claude Code installer stops with `Installation was killed before it could finish (exit code 134)`. He has searched for a matching fix and found none. This is a case to report rather than work around. For exit code 134 on Linux, exit code 137 on macOS, or any code without a listed fix, the step is to open a GitHub issue at https://github.com/anthropics/claude-code/issues.

The issue should contain two things: his operating system and the full installer output. Codes that do have their own fix are 137 on Linux (free memory), 134 on macOS (`dyld: cannot load`), 132 (`Illegal instruction`), and 129, 130, or 143 (an interrupted install, solved by rerunning).